Requests in the Message Batches API keep most of the features of Claude's Messages API, including vision, tools and caching. The exclusions form a short list. A batch request can't set `stream`, `speed` or `fallbacks`, and it can't set `max_tokens: 0`. It also can't use async tools, which means the wait tool or a `status` on a `tool_result`. Tools in general are supported; the async ones are the exception.